The Ask-Once, Then Route Convention governs Anthropic's portfolio-rebalance-review skill (Claude for Financial Advisors plugin) when more than one connected tool could supply a household's holdings and performance, most often two portfolio platforms. Its order is fixed. Claude first says which platform it will search and that a question follows, then runs one household or entity search in that platform only. It asks the advisor once which platform is the book of record, meaning the system to rely on for that household, and pulls only from that one. Searching the second platform before the answer, guessing and merging both are forbidden.